An operations lead at a small Toronto robotics shop has a screening memo that says to share it with patent counsel, but the shop has never engaged any. Where does he begin? The memo was written by the `/invention-intake` skill from the ip-legal plugin in Anthropic's claude-for-legal GitHub repository, and its closing notice for non-lawyers names a starting point when no counsel is engaged yet. It gives either the contact from the practice profile, which the plugin's cold-start interview writes, or the IP referral service of the professional regulator. The notice lists that regulator by place: the state bar in the US, the SRA/Bar Standards Board in England & Wales, the Law Society in Scotland, Northern Ireland, Ireland, Canada or Australia, or the equivalent in the user's jurisdiction. In Canada, that points him to the Law Society.